**`stop_reason`: check it on every structured outputs reply**

The `stop_reason` value in a Claude API response tells an app why Claude stopped. It matters even with structured outputs, where the request includes a JSON schema, because a model such as Claude Opus 5 might stop before the JSON is complete. A cut-off reply does not produce an API error, so error handling alone won't catch it. The app needs to read `stop_reason` every time, before it uses the JSON, and proceed only when the value is `end_turn`.